**Same group, same custom role, but only some members get in**

*We assigned one custom role with Can view for Security posture to a group of five in claude.ai. Three can open the page and two can't. What differs?*

Compare their role types on the Members page. A custom role gives access to the Security posture page only when the member's role type is **Custom**. For a member of another role type, such as **User** or **Admin**, custom roles give no access to this page, even though the group has the role assigned.

If the two blocked members are listed as **User** or **Admin**, that explains the split. The **Can view** setting in the role's **Security posture** row would apply to them only with the **Custom** role type.